**My company is on Claude's Team plan and I can't find the QuickBooks plugin anywhere. I figured it must be limited to Enterprise customers. Right?**

No, Intuit QuickBooks in Claude is offered on all Claude plans, on web and desktop, in the United States. When the plugin doesn't show up, check two things. First, confirm that you're in the United States. Second, on Team and Enterprise plans an Owner or Primary Owner has to add both the plugin and the connector first, so ask that person whether they've done it.

Once you have it, keep in mind that some features depend on your QuickBooks plan.